**Design note: what omitting `thinking` means across Claude models**

A service that routes Claude API requests to several models cannot treat a missing `thinking` field as one fixed setting. Extended thinking, the reasoning a model does before answering, has different defaults by model version.

- **Opus 4.7 and Opus 4.8:** leaving the field out means no thinking.
- **Claude Opus 5:** leaving it out runs adaptive thinking, exactly as `{ type: "adaptive" }` would.
- **Claude Haiku 5.5:** thinking is on by default, adaptive is the sole supported mode, and `budget_tokens` produces a 400.
- **Claude Opus 5.5, Claude Opus 5.6, Claude Sonnet 5.6:** thinking is always on, and omission equals `{ type: "adaptive" }`.

One consequence is that a request with no `thinking` field changes behavior when its model moves from Opus 4.8 to Claude Opus 5, although no other part of the request changed.

Switching thinking off also varies. Claude Opus 5 accepts `thinking: { type: "disabled" }` as long as `output_config.effort` is `high` or lower, and it answers with a 400 when `disabled` is combined with `xhigh` or `max`. Claude Opus 5.5, Claude Opus 5.6, and Claude Sonnet 5.6 offer no such option: `disabled` fails with a 400 at any effort, and a thinking budget fails the same way.

**Decision.** Routes that need reasoning send `thinking: { type: "adaptive" }` explicitly, so the intent survives a move between Opus 4.8 and Claude Opus 5. The router never sends `disabled` to the three always-on models. For Claude Opus 5, it checks the effort value first and blocks the `xhigh` and `max` combinations before the request is sent.